Structured outputs are the Claude Agent SDK option for results that code will consume. By default, an agent built with the SDK answers in free-form text. That default works for chat, but it falls short when the output has to be used programmatically. Turning on structured outputs, by giving the agent a schema, produces typed data that can be passed directly to application logic, written to a database, or handed to UI components.